**I assumed researchers mostly use Claude to polish manuscripts. Is that right, or is there data on what they do with it?**

Writing is only one of the main uses. Anthropic's report on how researchers use Claude found that four kinds of work make up about 80% of research sessions on Claude: coming up with ideas, gathering data, analyzing data, and writing. The 80% figure is the combined share of those four, measured in research sessions, so other kinds of work account for the remainder. The Claude Academy course AI Fluency for Scientists (beta) cites this finding in its lesson "See how scientists are using AI" and organizes that lesson's exercise around the same four uses.